**Who picks which tool results get reasoned about, my code or Claude? And does chaining calls depend on it?**

Claude picks. Interleaved thinking (reasoning between tool calls) belongs to adaptive thinking, so a model such as Claude Opus 5.6 determines when a result needs more thought, and it often skips thinking when the next call is obvious. If it moves on too fast, raise effort or add a system prompt line such as:

```text
After each tool result, reflect on what it shows and plan your next step before you act.
```

Chaining is a separate matter. Claude can make one tool call after another with or without interleaved thinking. What the feature changes is where thinking appears in the turn.